A kidney biologist has per-spot cell mixtures for a whole slide and asks whether different areas of the tissue hold different mixtures. The mixtures came from DestVI, which estimates cell type proportions at each spot and stores them in `prop_` columns. The enrichment-by-region recipe in the scvi-tools skill's spatial reference, from Anthropic's Bio-Research plugin in anthropics/knowledge-work-plugins, treats spot clusters as regions. She clusters spots with neighbors and Leiden at resolution 0.5, averages each proportion column per cluster, and draws the transposed table as an annotated seaborn heatmap using the `viridis` colormap.

```python
import seaborn as sns

sc.pp.neighbors(adata_spatial)
sc.tl.leiden(adata_spatial, resolution=0.5)

cell_types = adata_sc.obs['cell_type'].unique()
prop_cols = [f'prop_{ct}' for ct in cell_types]
region_props = adata_spatial.obs.groupby('leiden')[prop_cols].mean()

sns.heatmap(region_props.T, annot=True, cmap='viridis')
```